**Where in the request do I tell Claude its tools have changed?**

*I'm trying the mid-conversation tool changes beta in the Claude API and was looking for a new top-level parameter.*

The change goes in the conversation itself. You append a message with `"role": "system"` to `messages[]`, and its content holds `tool_addition` or `tool_removal` blocks. In Python the two forms look like this:

```python
{"role": "system", "content": [
    {"type": "tool_removal", "tool": {"type": "tool_reference", "name": "get_weather"}},
]}

{"role": "system", "content": [
    {"type": "tool_addition", "tool": {"type": "tool_reference", "name": "get_forecast"}},
]}
```

Each `tool_reference` identifies a tool by name. Send the beta header `inline-tools-2026-09-15` or `mid-conversation-tool-changes-2026-07-01` (only the latter on Bedrock Mantle and Vertex), and use a supported model such as Claude Opus 5.6.